**Q: Zocks already makes a finished meeting brief in its own app. Why doesn't `/pre-meeting` just grab that?**

The connector doesn't offer it. According to the `/pre-meeting` skill in Anthropic's Claude for Financial Advisors plugin, Zocks, the skill's example of a meeting-intelligence tool, has no "prep" endpoint. The Zocks MCP, the connector through which Claude reads Zocks data, exposes only atomized reads: contacts, meetings, per-meeting AI results and insights. The finished brief that the Zocks product UI generates isn't among them. For that reason the skill has Claude build the picture of the household itself from those individual reads when it assembles the client review prep doc.